`claude remote-control` runs a server, and the Claude Code sessions under it do not follow the `agentPushNotifEnabled` key. Whether Claude may push notifications to your phone from those sessions depends on the value saved to your account. To change it, open a Claude Code session in your terminal, run `/config`, and switch **Push when Claude decides** on or off. When the toggle already displays the value you want, flip it and flip it back so Claude Code writes that value to your account.